**`client.messages.create` with adaptive thinking and a tool (Python SDK)**

In the Anthropic Python SDK, `client.messages.create` can combine adaptive thinking, where Claude Opus 5 decides when and how much to reason, with a tool. The tool is a dictionary containing `name`, `description` and `input_schema`, passed in the `tools` list. The `thinking` and `output_config` arguments set reasoning display and effort.

```python
import anthropic

client = anthropic.Anthropic()

weather_tool = {
    "name": "get_weather",
    "description": "Get the current weather for a city.",
    "input_schema": {
        "type": "object",
        "properties": {
            "city": {"type": "string", "description": "City name"}
        },
        "required": ["city"],
    },
}

response = client.messages.create(
    model="claude-opus-5",
    max_tokens=16000,
    thinking={"type": "adaptive", "display": "summarized"},
    output_config={"effort": "high"},
    tools=[weather_tool],
    messages=[
        {
            "role": "user",
            "content": "Plan a road trip out of San Francisco with two stops, "
                       "weighing weather and drive time.",
        }
    ],
)
```